**I'm new to Cowork. If I hand Claude a task that involves a website, like grabbing some figures off a dashboard, what actually happens on my screen?**

A browser opens in the side panel. This is Cowork's built-in browser, and it appears when a task needs a website. Inside it, Claude navigates, reads, clicks and types. For your example, Claude would go to the dashboard, read the page and pull the numbers that the task calls for. Anthropic's changelog entry announcing the feature gives pulling numbers from a dashboard as one example and filling in a form as another. The work takes place in Cowork's own browser, so Claude doesn't need to borrow your Chrome browser for it.